**Self-hosted sandbox: both sides of the trade-off**

The self-hosted sandbox option in Claude Managed Agents (beta) runs an agent's tools and code on your infrastructure, and it costs you in two ways. First, you become the operator of the worker hosts, the machines running the program that executes tool calls. Second, four cloud environment features are no longer available:

* `file` and `github_repository` session resources
* Repository skill discovery
* Environment variable credentials in vaults
* The preinstalled runtimes and packages of a cloud sandbox